**Is it allowed to keep a cautious version of our MCP server in Claude's directory and hand enterprise customers a more powerful endpoint?**

Yes, that's a supported pattern. List the connector in the Anthropic directory with safe, broadly applicable defaults, then give enterprise customers a separate URL with elevated permissions or tenant-specific configuration. They add it as a custom connector, which is an MCP server that a user or an organization Owner adds to Claude by entering its URL.

Your directory listing doesn't extend to that second URL. Claude treats it as a custom connector, so it can mark the connector's open MCP Apps **Unverified**. The other custom connector limits apply too: it has no Anthropic review or in-product discovery, and Anthropic-held client credentials and file transfers aren't available. Describe both paths in your own product docs.